A developer runs a coding assistant that repairs failing builds. After short exchanges, input is billed cheaply, as expected. After a long repair session, the next call pays for the whole conversation again, and no error explains why.

The likely cause is the 20-block lookback window in Claude prompt caching. A breakpoint is a `cache_control` marker on a content block, telling the Claude API to cache the prompt prefix up to that point. To reuse earlier work, each breakpoint searches backward for an existing cache entry, and it walks at most 20 positions. If the previous entry sits further back than that, the breakpoint does not find it. The request still succeeds, so the miss is silent. When the assistant's misses follow long turns, the developer should count the positions between the new marker and the last cached block.